The rules of Resumable Messages, the Claude Platform beta feature for continuing a stopped turn with a resumption token, override other guidance about the same stop. Documentation for another feature may list its own steps for handling that stop. On a request that enables Resumable Messages, those steps are replaced, and the developer follows the Resumable Messages rules instead.